**Which delta types appear in a streamed Claude API response?**

A streamed Claude API response updates its content blocks through deltas, meaning changes sent while the response is in progress. Asked about the kinds of delta, the reference answer in Anthropic's Claude Cookbook guide on retrieval augmented generation listed two of them as of its July 2, 2024 publication. The first was `text_delta`, and the second was `input_json_delta`.